**Before I order genes: what does Binder Gauntlet check on the DNA side?**

Three features of a codon-optimised coding sequence are reported by the Binder Gauntlet developability checks in anthropics/life-sciences. The first is GC %, with an aim of 40–60 %. The second is the longest homopolymer, meaning the longest run of one identical base, which is flagged at ≥ 8. The third is direct or inverted repeats of ≥ 12 bp. The skill's reference gives the reason for choosing these three: the complexity screens that gene synthesis vendors run reject sequences on exactly these features.